An interface pAE below 10 works as a pass line only for AF2 initial-guess, the protocol it is calibrated for. When another structure predictor produced the number, it belongs beside the values of the controls instead of being judged against 10. The accompanying literature marks concern agreement with the designed pose: DockQ ≥ 0.49 is "medium", DockQ ≥ 0.23 is "acceptable", and the binder's Cα RMSD to its design should be ≲ 2 Å. These thresholds for re-predicted binder–target complexes are listed in check A1 of binder-gauntlet, Anthropic's skill for validating designed protein binders.